**Q: Building a full CRUD admin screen for user profiles on Claude Models on Google Cloud (Anthropic managed). Are all the operations there?**

All but one are confirmed. User profiles on this Anthropic-operated platform support create, retrieve, list and update. The docs don't list delete for this platform, so don't promise a delete button on the strength of the other four.

How you make the calls matters too, because older SDK clients fail on them. You can either upgrade to the latest SDK client or call the organization-level base URL. The Python SDK before 2.3.0, for example, sends user profile calls to the workspace URL, and they fail for that reason.